**Claude gave me a wrong answer yesterday and honestly it felt like it was making things up to fool me. What's going on, and can I do anything about it?**

It's an understandable reaction, but the usual cause is more mundane. When a large language model such as Claude produces incorrect information, it is usually a side-effect of missing, incorrect or low-quality context. Context here means what the model has in the current conversation, as opposed to what it learned in training.

You can influence this directly. If your question is one that Claude can't answer from training alone, add the relevant information to the question. Supplying that context can make the task noticeably easier for the model. It also helps to check that what you provided is itself correct.